A financial advisory firm may keep its files in Google Drive, in Box, in Dropbox or in Microsoft 365, and any one of these can serve as that firm's document store. Each of the four has a connector included in Claude for Financial Advisors, Anthropic's plugin of advisor workflows for Claude Cowork. The four names appear together in the plugin's file `partials/connectors/storage-examples.md`, which states: "The list gives examples, not a preference."